**When to ask Claude for something from an embedded dashboard**

Darnell is building a warehouse stock dashboard as an MCP App that renders in Claude. His first plan has the dashboard ask Claude for a summary as soon as it appears and then again every few minutes, so that floor managers always have fresh commentary.

Both triggers are the wrong moment for `app.sendMessage`, the MCP Apps SDK call that sends Claude a message from a view (one rendered instance of the app's UI in Claude). A view should send the message when the user clicks or presses a key in it, not when the view loads and not on a timer, so that the user expects what follows. Claude can also refuse messages that arrive quickly one after another. Darnell adds a "Summarize stock" button and moves the `app.sendMessage` call into that button's click handler.